**The `POST /` route of `daytona_webhook.py`**

`POST /` is the only route in `daytona_webhook.py`, the webhook app of the claude-quickstarts Daytona demo. It applies a 1 MiB body cap and a signature check, and then the SDK poller drains the self-hosted environment's work queue. Any work item whose environment or ID shape is wrong is skipped. If a started Daytona sandbox is already labelled with the session ID, the app reuses it.